Location pinning is the bigquery-api skill's term (anthropics/claude-tag-plugins) for how BigQuery ties a job to a location. A job runs in the location of the data it touches. After the job exists, every `jobs.get`, `getQueryResults` and `jobs.cancel` call has to pass that same `?location=` value:

```
GET  /projects/{p}/jobs/{jobId}?location=
GET  /projects/{p}/queries/{jobId}?location=
POST /projects/{p}/jobs/{jobId}/cancel?location=
```

Leaving the location out, or giving the wrong one, returns `404 notFound`, which the skill describes as misleading.